**Can a `ToolError` carry any kind of content block?**

My understanding was that `ToolError` in the Anthropic TypeScript SDK could hold rich content, images included. Is that right?

**Answer:** No. `ToolError`, the exception that a tool's `run` function throws to report a failure to the model, should be given either a string or text blocks. The limit comes from the Claude API: a tool result marked as an error is rejected if it holds any other content. A string is the simplest valid form:

```typescript
import { ToolError } from "@anthropic-ai/sdk/resources/beta/messages";

// inside run(), for example in a betaZodTool definition
throw new ToolError(`Failed to load page: ${result.error}`);
```

Here `result` is the output of your own tool code. When an image is what explains the failure, skip the throw and return the image from `run`.